**Q: Someone edited one of our Claude Code agent proxy profiles. Can the Compliance API tell me which settings they touched, or only that a change happened?**

It can name the settings. When a Claude Code agent proxy profile's configuration is updated, the Compliance API activity feed (`GET /v1/compliance/activities`) records an activity of type `ccr_agent_proxy_profile_updated`. That activity has an optional `updated_fields` array of strings, holding the names of the configuration fields included in the update, for example `"display_name"` or `"github_installation_permissions"`. The `profile_id` field (such as `"capp_01HX..."`) tells you which profile was updated, and `actor` tells you who made the change. Because `updated_fields` is optional, your code should handle activities where it is absent.

```
GET /v1/compliance/activities?activity_types[]=ccr_agent_proxy_profile_updated
```